**Q: I went looking for `client.Beta.Credentials` in the Go SDK and expected to add a credential first, then group it into a vault. How is this really organized?**

The order is reversed, and credentials are nested under vaults. In Claude Managed Agents, a vault holds the credentials that sessions use for MCP servers. The Go SDK's beta namespace splits the work this way:

- `client.Beta.Vaults` has `New` and `Archive`, acting on the vault itself.
- `client.Beta.Vaults.Credentials` has `New` and `Update`, acting on what the vault contains.

Create the vault before anything else, because its `vault.ID` is needed twice afterward: as the argument to `client.Beta.Vaults.Credentials.New(ctx, vault.ID, ...)` when adding a credential, and as `VaultIDs: []string{vault.ID}` in `anthropic.BetaSessionNewParams` when attaching the vault to a session.